Consider an operator who blocks all outbound traffic from a self-hosted Claude Managed Agents container. That step is the operator's to take, because these sandboxes have no default egress restriction. The agent's web searches and page fetches are still unaffected by the rule, since they execute server-side at Anthropic. To turn them off or limit their domains, use `enabled`, `allowed_domains` or `blocked_domains` in the agent toolset. The organization's web settings, on the Capabilities page of the Console, also govern these two tools, `web_search` and `web_fetch`.